**Case interview practice with Claude**

Claude can serve as a practice partner for consulting case interviews. It pulls data out of case materials, builds financial models from that data, and analyzes the work a candidate produces so that it can give feedback. Claude handles the repetitive parts of case preparation, namely data entry and organizing the spreadsheet, which leaves the candidate free to spend time on the strategic thinking the case calls for.